"Building AI-fluent organizations," a Claude Academy tutorial, describes how the idea of AI fluency is changing. Early work catalogued behaviors that can be observed in an AI conversation, for example clarifying the goal or identifying the audience. The tutorial says these are still decent coaching pointers for someone getting started. They have stopped being an effective measure of AI fluency at scale, because model intelligence has improved so much that AI can handle some of those behaviors without the user.